**Organization Rate Limits in the Claude API's Beta Reference**

The Claude API's beta organization reference includes an endpoint named List Organization Rate Limits. Its purpose is to list the Messages API rate limits for your organization. The method is GET and the path is `/v1/organizations/rate_limits`:

```
GET /v1/organizations/rate_limits
```

The same Rate Limits reference page defines an object called `BetaOrganizationRateLimitValue`, which pairs a kind of limit with its configured amount. It has two fields:

```
BetaOrganizationRateLimitValue object
  type: string
  value: number
```

The first field, `type`, is a string that names the limiter type, meaning which kind of limit the object describes. Anthropic's documentation gives two sample strings for it: `requests_per_minute` and `input_tokens_per_minute_cache_aware`. Both are offered as examples, so they should not be read as the full set of limiter types.

The second field, `value`, is a number. It holds the configured limit value for the limiter type named in `type`. Because the number is defined in relation to its limiter type, the two fields are read as a pair. When `type` is `requests_per_minute`, `value` is the limit configured for `requests_per_minute`. When `type` is `input_tokens_per_minute_cache_aware`, the same `value` field carries the limit configured for that limiter type instead.

A second object, `BetaOrganizationRateLimit`, appears on that reference page under a similar name. The `type` and `value` definitions given here belong to `BetaOrganizationRateLimitValue`.